**Q: I'm adding OAuth to an MCP server and want the design background. Which proposals deal with authorization?**

Six Specification Enhancement Proposals (SEPs) address authorization in the Model Context Protocol (MCP). Each one is Standards Track and has reached Final status.

| SEP | Subject | Created |
| - | - | - |
| SEP-985 | Aligning OAuth 2.0 Protected Resource Metadata with RFC 9728 | 2025-07-16 |
| SEP-990 | Enterprise IdP (identity provider) policy controls during MCP OAuth flows | 2025-06-04 |
| SEP-991 | URL-based client registration using OAuth Client ID Metadata Documents | 2025-07-07 |
| SEP-1046 | OAuth client credentials flow | 2025-07-23 |
| SEP-2207 | OIDC-flavored refresh token guidance | 2026-02-04 |
| SEP-2468 | Recommending the issuer (`iss`) parameter in MCP auth responses | 2026-03-25 |

To open one, use its number on the MCP docs site, for example `/seps/991`.